**Checking a bucket template before using it for EFS storage**

A team that builds S3 buckets from a standard template should inspect it before using it for Enterprise Frontier Safeguards (EFS), the feature that keeps retained Claude prompts and responses in customer-controlled storage. On Amazon Bedrock, a misconfigured bucket passes AWS's acceptance and then fails to receive deliveries. Two settings produce that outcome, and neither may be present: a bucket policy denying uploads that carry no encryption header, and an Object Lock default retention.